**Reading log-wrapper.sh piece by piece**

Claude Code hooks are shell commands triggered by session events. They receive JSON on stdin and report back through exit codes and stdout. Anthropic's article on configuring hooks (December 11, 2025) includes a debugging script, log-wrapper.sh, that sits around a hook's real command and records each run. It works in four stages.

First comes capture. The script names its log file and reads all of stdin into a variable:

```bash
LOG=~/.claude/hooks.log
INPUT=$(cat)
```

Next, jq extracts the tool name and the event name from that JSON. The `// "n/a"` part of each filter supplies a fallback, so a missing field is recorded as "n/a". A header line with the timestamp, event and tool is then appended to the log:

```bash
TOOL=$(echo "$INPUT" |
 jq -r '.tool_name // "n/a"')
EVENT=$(echo "$INPUT" | jq -r '.hook_event_name // "n/a"')

echo "=== $(date) | $EVENT | $TOOL ===" >> "$LOG"
```

The third stage pipes the saved input to the actual tool, given as the script's first argument, and saves that tool's exit code:

```bash
echo "$INPUT" | "$1"
CODE=$?
```

Finally, the code is logged and returned as the wrapper's own:

```bash
echo "Exit: $CODE" >> "$LOG"
exit $CODE
```

That last line matters because exit codes set a hook's basic outcome. Code 0 means success, code 2 is a blocking error that prevents the action, and other codes are non-blocking errors. A wrapped script that exits with 2 causes the wrapper to exit with 2 as well.